**My framework insists on a user message before every API call**

*After Claude returns `pause_turn` with the advisor still outstanding, I have nothing to say as the user. I also filter out server blocks before saving history. Problem?*

The filter is the problem, and the user message is unnecessary. To resume with the advisor tool (Messages API, beta header `advisor-tool-2026-03-01`), append the paused assistant message with its content intact, including the advisor's `server_tool_use` block, and resend with the same tool and header. No user message or `tool_result` block is required. The new response runs the pending advisor call and carries on with the executor model's turn. It may end in `pause_turn` again, so put this step in a loop. If the request enables Resumable Messages (beta), continue with the resumption token.